A mining equipment dealer's change process requires a go/no-go check after every credential move, and the developer of its parts-lookup assistant needs one that a colleague can read at a glance.

For a Helm install of a Claude Enterprise MCP tunnel that was just switched to a new connect token Secret, this command prints the Secret that each pod reads:

```bash
kubectl -n mcp-tunnel get pods -l app.kubernetes.io/instance=mcp-tunnel,app.kubernetes.io/component=gateway \
  -o jsonpath='{..env[?(@.name=="TUNNEL_TOKEN")].valueFrom.secretKeyRef.name}'
```

It selects the install's gateway pods and shows the Secret name behind each one's `TUNNEL_TOKEN` environment variable. The result is "go" only when the output holds the new name and no other. If the old name or any other name appears, don't continue, and keep the old token active, because revoking it disconnects an install that still uses it.

Installs with another install name use it in place of `mcp-tunnel`.